If your organization runs Cowork sessions in the cloud, in environments that Anthropic manages, the session count reported for a connector may be lower than the real figure. Many of those cloud sessions can be missing, whichever date you request. The Claude Enterprise Analytics API field with this limitation is `distinct_session_connector_used_count` in connector usage, and it behaves this way in both `cowork_metrics` and `chat_cowork_unified_metrics.sessions`.